It is late afternoon, and an advisor has a third-quarter check-in with a family tomorrow morning. Their open tasks, performance figures and plan sit in three different systems.

Claude for Financial Advisors, Anthropic's plugin for advisory practices, handles this with a meeting preparation workflow. Claude pulls the client record, open items, portfolio and plan snapshot from connected systems into one prep document, which Anthropic says can be read in 10 minutes. Anthropic's example prompt uses the `/pre-meeting` command:

```
/pre-meeting the Ostrelbys, Q3 check-in, tomorrow at 10am. Pull their record and open tasks from Wealthbox, performance from Addepar and the plan snapshot from MoneyGuide.
```

The prompt names the household, the meeting and its time, then assigns each item to a system: Wealthbox for the record and open tasks, Addepar for performance and MoneyGuide for the plan snapshot.